Have your secrets manager ready before you click **Create** on the claude.ai API settings page, because the complete secret appears a single time and is not shown in full again. The value to copy begins with the prefix `sk-ant-api01-`. It is the secret of a Compliance Access Key, which Claude Enterprise organizations use to call the Compliance API.